**Why matching on event `id` doesn't collapse EFS repeats**

Filtering webhook deliveries by their top-level `id` won't reduce Enterprise Frontier Safeguards (EFS) notifications to one per change on Claude Platform. One change to a customer's status can be announced several times, and those announcements carry different `id` values. The reverse mismatch also occurs: a notification shows up, and the customer's `programs.efs` field (`Programs.Efs` in C# and Go) has no visible change. A platform's handler has to tolerate both behaviors of the `user_profile.program_status_updated` event.